A travel-itinerary generator in PHP sometimes returns odd plans, and its developer has been copying prompts and replies into a separate log file, then matching them by hand to the traces of each Claude call. She would like the content recorded in the trace data itself.

With OpenTelemetry tracing, the Anthropic PHP SDK has a content mode setting for this. A span is the record of one traced operation, and setting `contentMode` to `'content'` records content in spans. The key sits under `traces`, inside the client's `openTelemetry` option:

```php
use Anthropic\Client;

$client = new Client(
    openTelemetry: ['tracerProvider' => $tracerProvider, 'traces' => ['contentMode' => 'content']],
);
```

This example also passes `tracerProvider`, so the client uses that specific OpenTelemetry tracer provider. The nesting matters when typing it out: `openTelemetry`, then `traces`, then `contentMode`.